**No per-channel switch to be found**

A nonprofit's operations director, Grace, gets complaints that Claude replies "Claude is disabled in this channel" in the volunteer coordination channel on Slack. She's an Owner, so she goes looking for a switch for that one channel and can't find one.

Some Claude Tag setups have a single **Respond in channels** switch on the **Slack** page instead of per-channel switches. In that layout, the reply has two possible meanings: **Respond in channels** is off, or the channel's workspace is switched off on its own.

Grace opens `claude.ai/admin-settings/claude-tag`, goes to the **Channels** tab under **Claude's access**, selects the **Slack** row, and checks that **Respond in channels** is on. A Claude Tag admin could do the same. She tests by mentioning Claude in the volunteer channel, and a reply tells her the fix worked.